Claude Managed Agents adopted the organization web settings on the Claude Console's **Capabilities** page in three steps during 2026:

- October 6: sessions began following the **Allow web search** setting.
- October 14: sessions began following the web search domain restrictions.
- October 20: Anthropic announced that the `web_fetch` tool follows the organization's web fetch domain restrictions.

The domain restrictions apply in addition to the `allowed_domains` or `blocked_domains` list on the agent's own tool.